**`⚠ Installed, but --config not applied`**

`claude plugin install` in Claude Code prints this message when one of the `--config` keys you passed isn't declared in the plugin's manifest. The full text is:

```text
⚠ Installed, but --config not applied: --config key "<key>" isn't declared in this plugin's userConfig.
```

Installation itself succeeds, but the value isn't applied. After the message, the command lists the keys that the plugin's `userConfig` (its declared options) does define, so you can compare them with the key you typed.